An operations manager at a logistics firm has asked Claude for dozens of dashboards, briefs and small tools over a few months. She can no longer tell which ones her staff still rely on and which have gone stale, and she wants to read how an experienced team handles the same pile.

The piece that addresses this is "How the Claude Code team uses Artifacts," a claude.com article by Kevin Martin dated December 16, 2026. An artifact is anything Claude makes for you. The article explains how the Claude Code team tells short-lived artifacts apart from lasting ones and how it keeps the lasting ones up to date. It covers the two kinds with examples of each, how routines (tasks Claude runs on a schedule) and live data keep lasting artifacts current, and what to save from short-lived ones before discarding them.